**Q: Claude Code usage report only gives me 20 rows. How do I get more per request?**

Set the optional `limit` query parameter. On the Claude API's beta Claude Code Usage Report endpoint, `GET /v1/organizations/usage_report/claude_code`, `limit` controls the number of records per page. You are seeing 20 because that is the default when `limit` is omitted. It accepts values from a minimum of 1 to a maximum of 1000.

```bash
curl -G https://api.anthropic.com/v1/organizations/usage_report/claude_code \
    -H 'anthropic-version: 2026-10-21' \
    -H "Authorization: Bearer $ANTHROPIC_API_KEY" \
    -d 'starting_at=2026-07-01' \
    -d 'limit=1000'
```

A page holds at most 1000 records. When the response's `has_more` field is true, more records exist, and you fetch them by passing the `next_page` token in the `page` parameter.